**Which model answered a Claude Code gateway test?**

An administrator who requests `claude-sonnet-4-6` through an LLM gateway for Claude Code may be answered by another model if a catch-all or prefix rule redirected the name. The place to find out is the gateway's logs. The test response to a minimal `/v1/messages` request settles a narrower question, whether the gateway got through to the provider, and the sign that it did is a `200` status together with a `content` field.